**Q: Anthropic told us that our customers have to apply for zero data retention themselves. How does that work? Do we submit something for them?**

You don't submit the application. On Claude Platform, when Anthropic tells a vendor that its customers (called "end customers") apply directly for zero data retention (ZDR) on Covered Models, each end customer files its own application in the Verification Portal at portal.anthropic.com. Your part is to send each one an enrollment link, and the customer applies from that link. Anthropic then reviews every application individually. A review can take several weeks, so allow for that wait when you plan dates with a customer.